**Decision guide: reporting conditions and requirements in a proposal review**

The proposal-builder skill belongs to Anthropic's Small Business plugin. Its output template governs the review message that an owner reads before a proposal is sent. These questions show how it treats the conditions that surround a price.

**Does the price depend on something unconfirmed?** List it under "Open assumptions". The template's pattern for each item is:

```
- <assumption> — <what happens if it's wrong, in dollars>
```

The assumption is paired with its consequence, expressed in dollars.

**Is that assumption also written into the proposal?** If so, the template's made-up rooftop job shows the effect. It assumes roof access by the existing ladder and adds USD 1,800 if a crane is needed. Since the proposal states the condition, the extra cost is handled as a change order and not argued over with the customer.

**Is the document a response to an RFP (request for proposal)?** Then compliance leads, and a compliance check goes just below the price. The template's reasoning is that a perfect price loses if the submission is non-compliant. Its invented Marion County example covers insurance, license, references and prevailing wage:

```
### Compliance check

✓ USD 2M umbrella — bound Jul 12
✓ CCB license current
✓ 3 references, all commercial, all over 2 years
⚠ Prevailing wage applies. I priced at the current rate sheet, which is
  about 22% over your standard labor. Confirm that's right.

Due Aug 8, 2 pm, submitted via county portal. Page limit 15; we're at 12.
```

The last line gives the owner the due date, the submission method and the page limit.